A newly created Claude Managed Agents (beta) session that does nothing and has no running sandbox is not broken. Session creation alone neither begins work nor provisions the container, and provisioning waits until the session first has a need for it. This registered-only state is what results from a create call that omits `initial_events`.